**An access request that goes to the cloud team**

A new data engineer joins an electric-scooter company whose support-ticket classifier uses Claude on a cloud platform. Her calls are refused, and a teammate suggests asking for "a Claude role", remembering how a previous employer added people in the Claude Console.

This setup works differently. When Claude is used on a cloud platform, the cloud account's access controls determine who can use Claude. Identity and access management (IAM) is one example of those controls. Her request therefore goes to whoever manages permissions in the company's cloud account.

For the platform-specific details, that person reads the page for the company's cloud platform. Those pages are listed under "Claude API versus cloud platforms" on the Claude API overview page.